**How to Triage a Failing Zoom REST API Call**

These steps follow the checklist in the rest-api skill of the partner-built Zoom plugin for Claude, found in Anthropic's knowledge-work-plugins repository. The checklist calls its opening questions "Fast Routing Questions (Ask First)", and they come before any fix is proposed.

1. **Identify the app type.** Find out whether the app uses Server-to-Server OAuth or User OAuth, the latter with authorization_code or PKCE.
2. **Name the endpoints.** Establish whether the calls target meetings, webinars, recordings, users, reports or team chat.
3. **Settle who the integration acts as.** It is either running account-level automation or performing actions on behalf of individual users.
4. **Collect the exact error.** Ask for the HTTP status together with the `code` and `message` that Zoom returned.
5. **List the scopes.** Scopes are the permissions attached to the access token. Get the list currently on the token and check whether those scopes match the endpoint being called.

If the error reads "Invalid access token" or "does not contain scopes", the checklist names four common causes to cover:

- The OAuth app type is wrong for the use case.
- The token came from the wrong account or the wrong app.
- The scopes were not granted, or were not activated.
- The integration uses `me` incorrectly, since User OAuth and Server-to-Server OAuth have their own rules for it.

Steps 1 and 3 bear on the first cause, step 1 also bears on the last, and step 5 bears on the third.